Auto-compact in Claude Code was improved for 1M-context models in version 2.1.260. After that release, Opus and Fable sessions compact shortly before the 1M-token limit. The same improvement addressed recovery compaction, which no longer times out at 10 minutes when the context is very large.